For months, the solo founder of a real-estate analytics tool has maintained scripts that start and stop machines for two jobs: plotting neighborhood price trends and generating small listing websites. Each job needs its own libraries, and the scripts break whenever traffic spikes. Environments in Claude Managed Agents replace that plumbing. An environment is a reusable configuration template for spinning up containers in Anthropic's infrastructure, and Anthropic handles scaling, container lifecycle and work orchestration. The founder can define one environment per use case: a data visualization environment with one package set and a web development environment with another. Each is created with `POST /v1/environments`, and every session names the one it needs through the required `environment_id`. If either environment uses `limited` networking and declares `packages`, it also needs `allow_package_managers: true`, or the request fails with a 400.